`rules.list()` and `rules.archive()`, both under `client.organization.federation` in the Anthropic Python SDK, enumerate and retire Workload Identity Federation (WIF) federation rules, the bindings between issuers and service accounts. The list call takes an optional `issuer_id` filter, and its endpoint responds with `{"data": [...], "next_page": "..."}`, a page of rules plus the cursor for the following page. The archive call takes a rule ID and returns the rule, including `archived_at`.

```python
client = anthropic.Anthropic()

rules = client.organization.federation.rules.list(
    issuer_id="fdis_01ABCDEFabcdef0123456789XY"
)
for rule in rules:
    print(f"{rule.id}: {rule.name}")

rule = client.organization.federation.rules.archive("fdrl_01ABCDEFabcdef0123456789XY")
print(f"archived_at: {rule.archived_at}")
```